Neither the Compliance Access Key (created in claude.ai) nor the Console Admin API key (created in the Claude Console) can pick up new scopes for Claude's Compliance API later. The scopes of a Compliance Access Key are immutable once it exists. A Console Admin API key never gains Compliance API scopes beyond those it received at creation. When a Compliance Access Key needs different permissions, create a new key with the scopes you want, and then delete the old one.